Subscribers to CoCounsel Legal who want to run Westlaw Deep Research from inside Claude have a plugin made for that purpose. It is found among the external plugins of the anthropics/claude-for-legal repository on GitHub, under the path external_plugins/cocounsel-legal, and it carries the same name as the subscription it serves: CoCounsel Legal.